Every case in the test set for a library's Claude-powered subject tagger comes back at 71%, whatever book description goes in. The developer suspects the scoring script but cannot tell where the fault lies.

Two control runs expose this kind of bug in an eval. The first is an oracle: the reference answers themselves, or an input that must pass. The second is a null: empty output, or one constant answer for every case. Both go through the whole pipeline, meaning the runner that invokes the app plus the grader that scores the result.

| Control | Example for the tagger | Expected score |
|---|---|---|
| Oracle | the librarians' reference tags | about 100% |
| Null | no tags, or "Fiction" every time | about 0% |

Any other outcome means the wiring needs fixing before a paid full run.